**Q: ARAG Home Rental is more than unpaid-rent cover, correct? I think there's legal help too.**

Correct. As described in the Claude marketplace listing for the ARAG Spain connector, ARAG Home Rental, which is designed for landlords of residential properties in Spain, combines unpaid-rent protection with legal assistance. The legal assistance extends to tenancy disputes, property-damage claims, repair and maintenance services, neighbours, owners' associations and other landlord-related issues. One condition applies to all of it: cover, limits, deductibles and exclusions are subject to the General and Particular Conditions, so those terms govern what is protected in a given case.